Accepted risk (`accepted_risk`) is a Security posture attestation value in claude.ai stating that a recommended security control is not in place and that the organization accepts the risk. While it is in effect on an automatic control (normally rated by a check) or a manual control (decided by a person), the control counts as Passed. A `passed` result is therefore not proof that the control has been implemented.